**Running quality control on single-cell RNA-seq data with Claude**

A researcher may ask Claude to remove low-quality cells from a single-cell RNA-seq dataset, judge how good the data is, plot QC metrics, find outliers by median absolute deviation (MAD), or work the scverse/scanpy way. Anthropic's anthropics/knowledge-work-plugins repository on GitHub covers those requests with an automated workflow that follows scverse best practices and pairs MAD-based filtering with comprehensive plots. That workflow is the skill named single-cell-rna-qc, which belongs to the Bio-Research plugin.